**The marking question in `demand-draft`**

One of the posture questions in the `demand-draft` skill concerns marking: does the demand letter need a "without prejudice" or "without prejudice save as to costs" marking? The skill, found in the litigation-legal plugin of Anthropic's claude-for-legal repository, gives this guidance: settlement communications do need one, while assertions of claim often don't. It also notes that jurisdiction matters, and it tells Claude to ask if unsure. The marking is confirmed for each matter before drafting starts.